Case 3 of an eval hands a Claude app a PDF, and the person checking the app's answer wants that document next to the transcript. In the claude-api skill's hill-climbing workflow, the runner arranges this on the line it writes for the case in the results file, stating the type (`pdf`), the location of the file and a short description:

```json
"attachments": [{"kind":"pdf","ref":"baseline/inputs/case_3.pdf","alt":"source doc"}]
```

Those three values are `kind`, `ref` and `alt`, and the list holding them is the `attachments` key of the `results.jsonl` row.